A presentation designer at a bank reviews a generated company profile and flags an inconsistency: the deal tables have blue headers with white text, while every other table uses a different header color.

The difference is intended in the Investment Banking / M&A tear sheet of S&P Global's tear-sheet skill (partner-built plugin, GitHub repository anthropics/financial-services). Its formatting notes call M&A Activity "the signature section." The M&A table headers use the Accent color #2E75B6 as fill with white bold text, the only departure from the standard #D6E4F0 header color, so that they catch the eye on a scan.

The same notes give Business Overview and Segment Breakdown the most visual weight. Business Relationships gets 6pt between each relationship group and full descriptors on each entry when space permits, and is compressed if the sheet is hitting page 3.